**Q: New to Claude Pro. Mostly coding plus some research and writing. Which model do I start with?**

Start with Claude Opus. It is the default model on the Pro, Max, Ultra and Team plans, and Anthropic recommends it as the starting point for most coding and knowledge work. Treat it as a baseline and move from there. You can go up to a larger model like Fable, or down to a less capable one like Sonnet, depending on the scope and complexity of what you're doing and on how much cost and speed matter to you. How you get Fable depends on your plan, and on some plans it runs on usage credits.